**Comparing the Count Queries in the tres-erp-rule-suggestions Transaction Profile**

The transaction profile that the TRES Finance plugin's tres-erp-rule-suggestions skill assembles rests on one GraphQL pattern. Each query groups `subTransaction` records by one or two fields, counts `id` under the alias `count`, caps the result with `aggregationLimit`, and reads `groupedAggregations`. The financial actions query shows the pattern:

```graphql
query {
  subTransaction(
    groupBy: ["type"]
    aggregations: [{field: id, function: COUNT, alias: "count"}]
    aggregationLimit: 50
  ) {
    groupedAggregations { groupKey results { alias value } }
  }
}
```

The queries differ in their grouping fields, their limits, and whether they also request `aggregationPageInfo { hasNextPage totalCount }`.

| Purpose | `groupBy` | Limit | Page info |
|---|---|---|---|
| Counts per wallet | `belongsTo` | 500 | No |
| Classification tags | `tx.classification.activity` | 100 | Yes |
| Custom label tags | `tx.customActivityLabel.labelValue` | 100 | Yes |
| Asset classes | `asset.assetClass.name`, `asset.assetClass.verificationStatus` | 500 | Yes |
| Wallet by asset class | `belongsTo`, `asset.assetClass.name` | 1000 | Yes |
| Financial actions | `type` | 50 | No |
| Top senders | `sender` | 30 | No |
| Top recipients | `recipient` | 30 | No |

The largest limit, 1000, belongs to the cross-tab of wallets and asset classes. The smallest, 30, applies to top counterparties, which take two separate queries, one for senders and one for recipients. Grouping by `belongsTo` yields IDs, so the skill has Claude cross-reference those IDs with the wallet data to recover each wallet's identifier and name.